**Q: In the Chat SDK × Claude Managed Agents quickstart, am I right that the tool loop and the web research run server-side in Managed Agents, with Vercel's Chat SDK just being the chat layer?**

Yes, that is the division of labor in `managed-agents/chat-sdk` of the anthropics/claude-quickstarts repository. Claude Managed Agents is the agent behind the chat, and all of its pieces are server-side: the tool loop, the sandboxed web research, the session state, and memory stores, which are optional. Vercel's Chat SDK owns the chat surface where the user talks to the research analyst.